# Decision Guide: Does Website Auditor Fit the Question You Have?

Website Auditor is a Claude marketplace plugin that joins AI-visibility checks with site audits. The questions below match common needs to what its listing says it offers.

**Do AI assistants recommend my website?** Answering this is the plugin's headline purpose. It checks and monitors how a site appears in ChatGPT, Perplexity, Claude and Gemini, and it returns an AI-visibility score.

**Is the site technically sound?** A standard technical audit runs alongside the visibility check. It examines SEO, security headers, broken links and performance.

**Has anything moved, and how do rivals compare?** The results include what changed over time and competitor comparisons. Specific fixes are returned as well.

**What will it cost to audit my own site?** That requires a Website Auditor subscription at $10/month. A 7-day free trial is available to eligible new customers; a payment method must be supplied, and nothing is charged until the trial ends.

**Which tools come with it?** There are 14: `get_sample_audit`, `get_ai_visibility`, `run_audit`, `get_changes`, `compare_competitors`, `track_site`, `untrack_site`, `list_tracked_sites`, `get_monitoring_status`, `get_benchmark`, `get_recommendations`, `generate_schema`, `get_report` and `check_upgrade_status`.

**What if I am undecided?** The `get_sample_audit` tool produces a full sample report with no API key and no setup, in exactly the shape that a real audit returns.